**Q: I've practiced compliance for years and my habit is never to rely on a law firm's client alert until I've seen the agency's own text. Does the reg-feed-watcher catalog in Anthropic's regulatory-legal plugin take the same view?**

Yes. The Regulatory Source Catalog for the reg-feed-watcher skill, in the claude-for-legal repository, defines two tiers. Primary means the regulator itself. Secondary means a commentator, aggregator or law firm that summarizes primary sources, so a law firm's write-up of a rule falls in the second tier. The catalog's instruction is direct: "Always trace a secondary source back to the primary before treating it as authoritative." If a firm summarizes an FTC rule, for instance, you go back to the FTC's own publication before relying on it.